**`_state.json` IDs and `prompt_id`**

`_state.json` holds the case IDs of the data split used when hill-climbing a Claude-powered app, that is, iterating on it against a fixed eval. Each stored ID must be written exactly as it appears in the `prompt_id` field of `baseline/results.jsonl`, the baseline run's result rows. The exactness matters because a runner may sanitize ids so that they work in file paths, and such a runner keys its rows on the sanitized form instead of the original one.